**Why can't I make my Claude Code artifact public?**

*I'm new to this. Claude Code published a dashboard page for me on claude.ai, and I want to send a link to someone outside the company who has no account. We're on a Team plan.*

Public sharing of artifacts is off by default on Team and Enterprise plans, so an Owner has to allow it. The Owner goes to **Organization settings > Artifacts** in claude.ai and turns on **External sharing** under the **Artifacts** toggle. Members can then publish artifacts to public links that anyone can view without signing in. One exception applies: if your organization uses customer-managed encryption keys (CMEK), members can't share artifacts publicly.